Marisol runs a small design agency that builds sites for local restaurants and dentists. While browsing the plugins on claude.com, she comes across one called Lindo AI and wonders whether it is meant for a business like hers or for someone making a single personal homepage.

The listing in the Claude marketplace answers that directly: it describes Lindo AI as "a website builder platform for agencies." The intended users are agencies, which matches Marisol's line of work. The rest of the listing fits that description, since its short summary reads "Create websites, pages, and blog posts with AI. Manage clients and credits." To try it, Marisol can open the Lindo AI page at claude.com/marketplace/plugins/lindo-ai and choose "Add to Claude," which opens in a new tab.